**Q: 2L here, not doing bar prep yet. My understanding is that the law-student plugin steers people like me to a study plan before any drilling. Correct?**

Correct. For a regular law student who is not in bar prep, the cold-start-interview skill of the law-student plugin, in Anthropic's claude-for-legal repository, tells Claude to suggest a plan before a drill. The skill's reasoning is that "Plans beat cold-drilling for a semester." The starting point it names is this command:

```
/law-student:study-plan
```

That skill builds a study schedule from your classes, exam dates and weak areas. It also suggests when to drill, when to outline and when to do practice exams.